**Project chat usage looked too low in the Analytics API. Was that addressed?**

*Our Get Chat Project Usage numbers in the Claude Enterprise Analytics API seemed lower than what people actually do in projects. Were messages being dropped?*

Some were. The endpoint left out certain messages in project chats, for example those sent after a chat moves into a Cowork cloud session (a sandbox where Claude runs code). A fix scheduled for November 24, 2026 makes it count most of them. With the fix, `message_count`, `distinct_conversation_count`, and `distinct_user_count` can be higher, and additional projects can appear in results. It applies to data for November 20, 2026 (UTC) and later, so counts already pulled for those days can change. Days before that aren't recounted.